**Which key matters more for an MCP tunnel, the CA's or the server certificate's?** I guard the CA key carefully but have been more relaxed about the proxy's key. Claude Enterprise.

For impersonation, either one does the job. An attacker who holds a connect token (the credential that authenticates the tunnel client's outbound connection) and one private key, your certificate authority's or your server certificate's, can run a proxy that Anthropic trusts. That proxy can read your requests, OAuth tokens among them. The TLS session from Anthropic to your proxy doesn't stop an attacker who impersonates the proxy this way. If either private key could be exposed, follow the response for a tunnel compromise.